**Thinking type decides how Claude Sonnet 5.5 progress summaries are requested**

Adaptive thinking and `between_tools` (the setting with no up-front thinking) expose summaries of Claude Sonnet 5.5's between-tool notes differently. Adaptive thinking requires `display` set to `"updates"` together with this beta header:

```text
anthropic-beta: thinking-display-updates-2026-08-18
```

With `between_tools`, the `thinking` blocks hold their summaries already, and the setting takes only its type:

```text
thinking: {"type": "between_tools"}
```

Sending `display`, or any `thinking` field besides `type`, with `between_tools` returns a 400 error.